**Q: Odd one: in `plan` mode, most of my `always_ask` tools prompt through `canUseTool`, but the lookup tool doesn't. Why would that one be different?**

It is probably annotated `readOnlyHint: true`. In the TypeScript Agent SDK's `plan` permission mode, while auto mode is available and its plan-mode review is on, calls to an `always_ask` in-process MCP tool with that annotation go to the auto mode classifier, which can allow them. Calls to your other `always_ask` tools reach the callback. To route the read-only tool there too, add `destructiveHint: true` alongside the existing hint:

```typescript
{ annotations: { readOnlyHint: true, destructiveHint: true } }
```

The `always_ask` policy list requires Agent SDK v0.3.301 or later and Claude Code v2.1.301 or later.